The Claude marketplace listing for the MLflow Skills plugin suggests example prompts to try in Claude Code. Five of them are "instrument my agent with MLflow tracing", "evaluate my agent's response quality", "analyze this trace — why did it fail?", "fix this agent issue" and "set up MLflow for my project". The plugin routes each request to the appropriate skill, and it requires MLflow 3.8+.